**Q: People keep mentioning "explore, plan, code, commit" for Claude Code. What does each step actually do?**

Each stage of Claude Code's Explore, Plan, Code, and Commit workflow has its own job:

- **Explore** supplies Claude with the context it needs about your project.
- **Plan** produces a plan of action, and Claude measures its success against that plan.
- **Code** is the exchange between you and Claude that continues until you settle on the final outcome.
- **Commit** is where you review the code and push it, which frees you to begin the next feature.

Once you have committed, the cycle starts over for the next piece of work.